At a university, an instructional technologist wants sharp snapshots of the slides that lecturers present in Zoom, and she asks how often she can get one. The answer depends on the image format, as the manual WebSocket example in the partner-built Zoom plugin's RTMS skill (anthropics/knowledge-work-plugins) shows.

Zoom RTMS screen share parameters use `content_type` 3 (RAW_VIDEO). The `codec` is 5 for JPG, 6 for PNG or 7 for H.264, and `resolution` is 1 for SD, 2 for HD, 3 for FHD or 4 for QHD. The `fps` range is 1 to 30, yet JPG or PNG screen share is limited to a maximum of 1 fps. One FHD JPG per second suits her slides, and a higher rate would call for H.264. The example's settings fit her case:

```javascript
{
  content_type: 3,     // RAW_VIDEO
  codec: 5,            // JPG
  resolution: 3,       // FHD
  fps: 1
}
```